**I searched the Get Project Usage response for `claude_project_id` and found nothing. Also, a few labels come out empty. Did I call it wrong?**

Probably not; the field is named differently on each side. Rows in a Usage and Cost Analytics API report use `claude_project_id`, while Get Project Usage and Get Chat Project Usage in the Claude Enterprise Analytics API call it `project_id`. Find the entry whose `project_id` equals the row's `claude_project_id`, then read `project_name` from that entry. Empty labels can be legitimate, since either endpoint can leave a project without a name, so make your code tolerate that case. Reports by project are in beta for Claude Enterprise organizations with access to project tags.